**Need about 250k tokens in one response. Which Claude models can do it, and how?**

Use the Message Batches API with the beta header `output-300k-2026-03-24`, which allows up to 300k output tokens. The supported models are Claude Opus 5.5, Claude Opus 5, Claude Opus 4.8, Claude Opus 4.7, Claude Opus 4.6, Claude Sonnet 5.5, Claude Sonnet 5, Claude Sonnet 4.6, and Claude Haiku 5.5.

Two conditions apply. The higher ceiling is a beta feature that requires the header, and it is tied to Message Batches, not the synchronous Messages API. For example, Claude Haiku 5.5 stops at 128K output tokens synchronously. Claude Fable 5.1 is not among the models listed for the header, so plan around its 128K max output.